**Q: On NetSuite I know there's usage history and an account time zone. We're an Infor M3 shop, so what does Claude for Manufacturing use for those two things on our side?**

For usage and open demand, the Claude for Manufacturing plugin calls `MMS080MI_LstMtPlByItmWhs` in Infor M3. This stands in for usage history in Oracle NetSuite, and the fields used are `PlanningDate`, `TransactionQuantity`, `OrderCategory` and `OrderNumber`.

For the server clock, the plugin calls `ARS200MI_ServerTimeZone` and reads the field `UTCTime`. The NetSuite equivalent is the account time zone. Both calls appear in the table in `shared/erp-connectors.md` that lists the only M3 calls a skill may make.